**Q: I've set up the library path and `sdk.lib` for my Zoom Meeting SDK project on Windows. Am I right that I also have to put a DLL somewhere my executable can find it?**

You're right. Among its linker-error checks, the Zoom plugin's troubleshooting checklist (in Anthropic's knowledge-work-plugins repository) says that the SDK's DLL, `sdk.dll`, must be either in the same directory as the executable or in PATH. The fix it gives is to copy `SDK\x64\bin\sdk.dll` to your output directory. While you're there, confirm one more item from the same list: the architecture of your project has to match the architecture of the SDK, with both set to x64.